Instructions don't reach Claude only through the system prompt. A file, a transcript or a web page that the product processes can carry hidden ones. To keep an offering non-promptable, the developer connects just the tools and data required for the task and nothing beyond them. The developer also follows Anthropic's guidance on this threat, which goes by the name indirect prompt injection.